A cloud administrator maintains an inventory of which AWS keys and roles her company's vendors use. When a teammate edits the encryption key record in their Claude organization, she wants to copy the AWS details from the reply into that inventory.

The Claude API's beta Update External Key endpoint, `POST /v1/organizations/external_keys/{external_key_id}`, returns the external key config (the organization's CMEK record), including `provider_config`, the KMS provider identity and auth coordinates. In the example response, an AWS config has four fields:

```json
{
  "kms_arn": "arn:aws:kms:us-east-1:111122223333:key/abcd1234-5678-90ab-cdef-000011112222",
  "type": "aws",
  "region": "us-east-1",
  "role_arn": "arn:aws:iam::111122223333:role/anthropic-cmek"
}
```

`type` is `"aws"`, `kms_arn` holds the key's ARN, `region` is an AWS region such as `us-east-1`, and `role_arn` is the ARN of an IAM role. Once any workspace references the config, `provider_config` cannot be changed.